"Just delete the `Wef` folder" is a widely circulated fix for stale Office add-ins, and on Windows it erases a Claude for Office user's conversations along with the manifest cache. Skills, MCP registrations and memory go too, because all of them are kept under `%LOCALAPPDATA%\Microsoft\Office\16.0\Wef\webview2\…`, and Anthropic has no way to restore them. Before any such wipe, the claude-for-msft-365-install plugin's `debug` command directs the admin to run `:export-data`, another command in the same plugin.